**Self-test: true or false on the Rate Limits API**

Decide on each statement about the Rate Limits API, part of the Claude Platform Admin API, before reading the answer.

**1. The API is read-only.**
False. It reads the limits configured for an organization and its workspaces, the same data that appears on the Claude Console's Rate limits page, and it can also set and clear a workspace's rate limits.

**2. An organization on the claude.ai Team plan can call it.**
False. The Admin API isn't offered to organizations on that plan.

**3. An individual Claude Console account has a route to the API.**
True. Such an account can't create an Admin API key as it stands, so it must first set up an organization on the Organization settings page (`platform.claude.com/settings/organization`). A company with an existing Console organization can use the Admin API with it.

**4. `/v1/organizations/rate_limits` reports limits for every Anthropic product.**
False. It covers organization-level limits for the Messages API and its supporting resources. Limits for other products, Claude Managed Agents among them, are left out.

**5. On Claude Models on Google Cloud (Anthropic managed), you can read limits through this API.**
True. The endpoints that read limits are callable there. Replace `https://api.anthropic.com` and the Admin API key with that platform's base URL and credentials.

**6. A gateway can safely ship with its limits as constants.**
False. Fixed values fall out of step when Anthropic adjusts limits. A gateway or proxy should fetch the current limits when it starts and refresh them on a schedule.